**Two events for each new Claude Tag channel**

Code that counts Slack channel setups from the Activity Feed should expect a pair of events for every request that sets a channel up. The pair also appears when the request ended in a channel setup error, since the setup happened first. The two events are named `ccr_agent_slack_binding_created` and `ccr_agent_created`. Such requests go to the Claude Tag API, a beta restricted to Claude Enterprise organizations.